Switching off an event-driven listener script in the email-agent demo (anthropics/claude-agent-sdk-demos, TypeScript) starts on the client, which sends the server the listener's ID and the desired state over WebSocket. For a listener whose ID is `boss_urgent`, disabling it looks like this, and `enabled: true` would turn it on:

```typescript
ws.send(JSON.stringify({
  type: "listener_toggle",
  listenerId: "boss_urgent",
  enabled: false
}));
```

This client-to-server message is defined in the demo's Listeners specification under the type `listener_toggle`.